**In the Claude Desktop app's Code tab I'm seeing "Authentication required · Sign in again to continue". Guides mention `/login`, but my error doesn't. Is this something else?**

It is the same not-logged-in error with different wording. Claude Code normally prints `Not logged in · Please run /login` when no valid credential is available for the session. In a session that the Claude Desktop app runs, such as the Code tab or Cowork, the message reads:

```text
Authentication required · Sign in again to continue
```

For these sessions, you sign in again from the Claude Desktop app.